A surf school's tide-and-swell app answers some questions from Claude's own knowledge and others by having Claude ask for a lookup in the school's forecast database. The developer already logs consumption for the plain questions and assumes the lookup questions will need a separate meter.

They don't. Letting Claude call the forecast function is tool use on the Claude API, and the response to a tool use prompt reports input and output token counts in its `usage` metrics, exactly as any other response does. The existing logging can read `usage` from every response. A client tool, one the app runs itself, needs a second request to return the `tool_result`, so the developer records `usage` for that response as well. If the app later adds a server tool such as web search, usage-based charges can apply on top of the logged tokens.